**My Claude prompt has six sections that I'd like to cache separately. Can I tag all six, and does the bill grow with every tag?**

Six is over the limit. Prompt caching on the Claude Messages API allows up to 4 cache breakpoints per prompt. A breakpoint is a `cache_control` parameter that marks the end of a prefix to be cached, so your six sections have to share four markers at most.

The tags themselves are free, and a prompt with four of them is priced by the same rule as a prompt with one. Charges come from three things only: content written to the cache, content read from the cache, and regular input tokens for whatever stays uncached. The amount of content cached and read determines the cost, and the breakpoint count does not.